**What users lose when Claude Desktop's `%LOCALAPPDATA%` folders aren't persisted**

The folders `Claude-Data`, `Claude-3p` and `Packages\Claude_pzs8sxrjxfjjc` under `%LOCALAPPDATA%` carry Claude Desktop's data across sign-ins on a non-persistent Windows virtual desktop (VDI). Without them, users lose that data at each Windows sign-in. For example, they sign in to their Claude account again, lose their list of local and SSH sessions, and re-add their own SSH connections. Desktop is also unable to rejoin a task that is still running on a remote machine.